Self-hosted Claude Managed Agents keeps the server, its database, and the sandboxes on your infrastructure, but conversation data still travels to the inference provider. For each model call, the server sends the conversation so far. That content includes tool inputs and tool results. The provider that receives it is the Claude API by default, and you can configure a different one.